A product manager at an accounting software vendor is drawing the onboarding flow for client firms. The team uses Claude Platform on AWS, and each firm has a user profile. He wants to know what his developers get back when they request a sign-up link for a firm, and who is meant to receive it.

The request goes to the Create Enrollment URL endpoint of the beta User Profiles API, `POST /v1/user_profiles/{user_profile_id}/enrollment_url`. Its return value is a `BetaUserProfileEnrollmentURL` object. The object is a URL to hand to the entity that the user profile represents, so that the entity can enroll in a program. In his diagram, the link therefore travels from the vendor's backend to the client firm, and it leads the firm to the Verification Portal.

The link stays valid until the object's `expires_at` time. On the Claude API, an action URL is created instead.